Is the allowlist on right now, and could an admin repair it after a mistake? A read of the IP allowlist through the Claude Admin API (beta) answers both. An allowlist that is off comes back as `"enforcement": { "type": "disabled" }`. One that is on has `enforcement.type` set to `enabled`, together with an object such as `{ "type": "any_address" }`. That object, worth inspecting ahead of the first write to be sure of a way back in, is `admin_access`.